# Self-test: four client situations on self-hosted Claude Managed Agents 0.20.0

Predict each outcome on a server upgraded from 0.18.0 to 0.20.0, then read the answer.

**1. An importer sends 120 events in a single request.**
The server returns a `400` error. Release 0.20.0 capped a request at 50 events, so the importer needs at least three requests, such as 50, 50, and 20.

**2. A dashboard reads `/cma-server/environments/{id}/sandbox_options` with the same headers it used on 0.18.0.**
It gets a `400` error. That route began requiring one more beta value in the `anthropic-beta` header:

```
self-hosted-2026-12-01
```

Three other routes under `/cma-server/` share the requirement: `sessions/{id}/sandbox`, `sessions/{id}/egress`, and `admin/model_requests/{message_id}`. Add the value to each such request and keep it out of the client's defaults. A deployment on 0.17.0 or earlier adds it after the upgrade.

**3. A reviewer clicks "approve" twice on one tool call, and the interface waits for `session.status_idle` after each click.**
The second wait may never finish. A repeated answer to a call that's already closed might produce no idle event. This holds whether the client approves, denies, or sends a result, so the client shouldn't wait in that case.

**4. A support script runs the old admin CLI's `find-message` command.**
The command fails against 0.20.0. Point the script at `cma-server-admin`, taken from the new release's archive.